**Q: When is a task worth turning into a Claude skill?**

Anthropic's guide to creating Skills offers a two-question test: Have I done this task at least five times? Will I do it at least ten more times? If the answer is yes, a skill makes sense.

A skill is a set of custom instructions, written in a SKILL.md file, that extends Claude's capabilities for a specific task or domain. The guide advises against writing skills speculatively. It says to start with use cases and build a skill when you have real, repeated tasks, since in its view the best skills solve problems you encounter regularly.